**Q: I always read a null `workspace_id` in Anthropic's analytics usage report as "the default workspace". On our Claude Platform organization the default workspace has an actual ID, though. Which is correct?**

It depends on the type of organization. In the beta endpoint `GET /v1/organizations/analytics/usage`, `group.workspace_id` is the tagged ID of the workspace where the usage occurred, such as `wrkspc_01AbCdEfGhJkLmNpQrStUvWx`. For a Claude Platform organization that includes the default workspace, so what you see is expected.

Null applies to a Claude Enterprise organization: usage in its default workspace, which is its only workspace, has a null `workspace_id`. In either kind of organization, the field is populated only when `workspace_id` is in `group_by[]`, so check the request before drawing conclusions from an empty value.